A school district's IT coordinator is rolling out Claude Desktop through the district's own third-party (3P) setup. Some computers run older versions of the app, and he wants none of them to show the Claude.ai sign-in. Comparing a freshly exported profile with an old one, he spots a key that he never added.

That key is `disableDeploymentModeChooser`. Claude Desktop v4.23118.0 (2026-11-05) changed profiles exported from Setup with Deployment mode set to Third-party only so that they also set it. Its purpose is to make earlier versions hide Claude.ai sign-in too. He should leave the key in place. To produce such a profile, he sets Deployment mode to Third-party only in Setup and exports.